**Worked example: an eval before a prompt rewrite**

A developer maintains a support app that uses Claude to classify incoming tickets, and she plans to rewrite its prompt. A prompt rewrite is one of the typical triggers for building an eval, along with moving to a new model or adding a tool. She wants a measurement of whether the app is working now, so that she can see whether the rewrite improves it.

She runs the `claude-api` skill's eval-building command with an argument:

```
/claude-api build-eval ticket classification
```

The first interview question would be what she wants to measure, and the words "ticket classification" are treated as her answer to it.

The interview then works through the main decisions with her: where the inputs come from, what type of grader to use, what "good" means for a classification, and which guardrails matter.

With those settled, the three parts of the eval come together. There is a set of example tickets, a way to run the classifier on each ticket, and a way to grade each result. Her repository already uses pytest, so the runner is written as a pytest suite. A plain Python script is the more common choice, but the eval should follow how the codebase is structured and should not impose a framework on it.

After the run, the chat shows a one-line headline and a path to `report.html`. She opens that file to go through individual tickets, their prompts and the per-case scores, which are generally not listed in the chat.